**New here. A vendor gave me an "MCP endpoint URL". What do I do with it in Claude Managed Agents?**

That URL identifies a remote server that speaks the Model Context Protocol (MCP), a standardized protocol for reaching external tools, data sources and services. The MCP connector in Claude Managed Agents (beta) connects your agent to such servers, so the agent can use what the vendor's server offers.

You declare the server on the agent with a name and that endpoint URL in `mcp_servers`, then add a matching `mcp_toolset` entry in `tools`. Amazon Bedrock is the exception: there, AgentCore Gateways replace server URLs, so the endpoint isn't declared the same way.